The activation phase described in `component-patterns.md`, from the plugin-structure skill of Anthropic's plugin-dev plugin, gives separate triggers for skills, hooks and MCP servers in a Claude Code plugin. Claude Code loads a skill when the task context matches that skill's description. It calls the matching hooks when an event occurs. When a tool call matches an MCP server's capability, Claude Code forwards the call to that server.